`tool_choice: type "tool" and "any" are not supported for this model.` is the Claude API's 400 for forced tool use, meaning `tool_choice: {type: "any"}` or `{type: "tool", name: ...}`. It comes from Claude Fable 5.1 and 5.2, Claude Mythos 5.1 and 5.2, Claude Opus 5.5 and 5.6, and Claude Sonnet 5.5 and 5.6, and it appears on `count_tokens` and Batches as well. One alternative is structured outputs. The other is `auto` with a prompt instruction to use the tool, plus `strict: true` for schema-valid arguments.

```json
{"tool_choice": {"type": "auto"}}
```